On Monday morning, Aisha, who manages a small commercial cleaning firm, faces an inbox mixing emergencies, ordinary quote requests, vague one-liners and jobs her crew doesn't do. She needs to know which messages need her personally.

The speed-to-lead skill in Anthropic's Small Business plugin sorts inbound inquiries into four buckets, each paired with an action:

- **Hot**: route to a human now. The inquiry fits the owner's profile and shows urgency.
- **Qualified**: reply and book. It fits, with no time pressure.
- **Unclear**: reply with one question, because there isn't enough information to sort it.
- **Out of scope**: reply honestly and refer on. It is the wrong service, outside the area, too small, or something the owner does not do.

Claude sorts against criteria Aisha has stored once, and each inquiry lands in one bucket only. The plugin pauses before acting, so nothing sends without her say-so.